**Options in the LSEG plugin for Claude: what's covered?**

Options are handled by the Option Volatility workflow, in the Equities & Derivatives group of the LSEG plugin for Claude. It analyzes the vol surface (volatility surface) and prices specific options with full Greeks. It also compares implied volatility with realized volatility to identify trading opportunities. The plugin draws on LSEG's market data and analytics, and it is designed for analysts, portfolio managers, traders and strategists who have active LSEG data entitlements.